# Worked example: a long terminal session in Claude Code 2.1.290

A developer spends a day in an interactive Claude Code session in the terminal, running version 2.1.290 in auto mode. Four changes from releases 2.1.288 and 2.1.290 affect the session.

She writes a long prompt with a pasted log and an image, then clears it with Ctrl+C by mistake. Pressing Up on the empty prompt restores the draft, including the pasted text and the image. This recovery was added in 2.1.288, along with Ctrl+F for finding a session by name in the agents view.

The task needs many web searches. Before 2.1.290, the interactive session's WebSearch budget ended after 200 calls. In 2.1.290 it refills over time at 100 calls per hour. The variable `CLAUDE_CODE_WEB_SEARCH_REFILLS_PER_HOUR` would let her set another rate, and 0 turns it off.

During a tool call, an MCP server asks for more OAuth scope, and Claude Code shows the re-authenticate prompt added in 2.1.288. Later, a server that can't report when she is done sends a URL prompt. The tool call waits for "I'm done, continue", so she finishes in the browser first.

By late afternoon the conversation is too long for auto mode's client-side safety classifier to review. Since 2.1.288 it is compacted, instead of every tool call prompting or failing. Her environment pins `ANTHROPIC_DEFAULT_SONNET_MODEL` to Claude Sonnet 5.5. The client-side classifier ignores that pin, as it would one naming Opus 5.5, and uses Claude Sonnet 5.